A newly made agent in Managed Agents, a beta of the Claude API, begins at `"version": 1`, and the number goes up whenever that agent is modified. Next to the version come an identifier such as `agent_011CZkYpogX7uDKUyvBTophP` in `id`, the timestamps `created_at` and `updated_at`, and `"archived_at": null`. The marker `"type": "agent"` identifies the whole thing as an agent object, which is what a 200 response from Create Agent (`POST /v1/agents`) returns.